To check from within Claude Code whether a claude.ai account belongs to the Cyber Verification Program, or to another verification program, there is a slash command that lets you view the programs the account is in. Version 2.1.335 of December 3, 2026 introduced it, and it is typed as `/access`.